**Worked example: reconstructing one Workflow run from Claude Code events**

An engineer wants to see every API request and tool result from a single run of the Workflow tool in Claude Code. The team already exports metrics and events through OpenTelemetry.

She begins in the metrics backend and finds no workflow attribute there. Claude Code keeps `workflow.run_id`, `workflow.name`, `prompt.id`, `workspace.host_paths`, `agent_id` and `parent_agent_id` off metrics, because they would cause unbounded cardinality. They exist only on events, so she moves to the event data.

The Workflow tool result reports a run identifier, and `workflow.run_id`, which starts with `wf_`, matches it. The attribute is present on the API and tool events emitted by agents belonging to that run. Filtering on the one value gives her the run's API requests and tool results.

Each of those events shows `workflow.name` as `custom`. The attribute normally holds the script's `meta.name` and is emitted alongside `workflow.run_id`, but a name appears verbatim only when the run executes an unmodified built-in script. Her team had edited a copy of a built-in script, which counts as user-authored. Names of that kind are replaced with `custom` unless this variable is set:

```bash
export OTEL_LOG_TOOL_DETAILS=1
```

To see which subagent raised an event, she looks at `agent_id`, which requires Claude Code v2.1.310 or later. It has values such as `a3f2c1b4d5e6f7a80` and appears on a subagent's API, tool and `assistant_response` events, and on `subagent_completed` for the finished subagent. Main-session events and in-process teammate events don't have it. To relate events to the prompt that started them, she uses `prompt.id`, a UUID that links a user prompt with all later events until Claude Code clears or replaces it.